**Transcripts in the hillclimb state schema (v2)**

The hillclimb eval report is built in two stages. An adapter reads a run directory and produces `state.json`, and a renderer turns that state into `report.html`. Inside the state, a transcript is an ordered list of `Turn` objects, one per entry in the conversation.

Two fields are required on every `Turn`. The first is `role`, which takes one of five values: `"system"`, `"user"`, `"assistant"`, `"tool_call"` or `"tool_result"`. The second is `content`, a string whose format depends on the role. User, assistant and system turns carry markdown, while tool turns carry the pretty-printed arguments or the pretty-printed result.

```ts
{
  role: "system" | "user" | "assistant" | "tool_call" | "tool_result",
  content:  string,
  name?:    string,
  thinking?: string,
  attachments?: Attachment[],
}
```

The remaining three fields are optional. `name` identifies the tool on a `tool_call` or `tool_result` turn. `thinking` holds the assistant's extended thinking, and the report displays it as a collapsible block. `attachments` is an `Attachment[]`, where an `Attachment` points to an artifact such as an image, a PDF or a code file through its `ref` field.

Attachments on a turn represent artifacts that were produced or consumed at that point in the conversation. The renderer places them below the turn's content. A file that the model wrote, or a plot that it generated, therefore belongs on the turn where it appeared.

The built-in adapter needs no conversion step for transcripts, because it loads `traces/<id>.json` directly as a `Turn[]` list. In that file a tool call is one entry, `{role: "tool_call", name, content}`, and the tool's result is another entry, `{role: "tool_result", content}`.